**To get the second page of compliance review notices, do I just send `page=2`?**

No, `page` isn't a page number. On the List Review Notices endpoint of the Claude API's beta Compliance API (`GET /v1/compliance/review/notices`), `page` takes an opaque cursor copied from a previous response.

Leave `page` out of your first request. The response holds a `data` array with that page's notices and a `next_page` value. Pass `next_page` back as the `page` query parameter to fetch the following page, and stop when `next_page` is null, which marks the last page.

A cursor works only with the filters and sort order of the request that returned it, so keep parameters such as `case_id`, the `created_at` filters and `order` unchanged while paging.